**Worked example: fixing an internal HTTPS server from a Mac for Claude Desktop on third-party (3P)**

Priya administers a 3P deployment and wants `git.example.com` to remain reachable once commands that Claude runs in chats and tasks stop connecting to servers with only older encryption. The same steps would apply in Claude for Government.

She opens a Bash terminal on her Mac, on her users' network, and runs `openssl version`. The built-in tool is LibreSSL, which can give wrong results for this check, so she installs OpenSSL. She continues only when the output starts with `OpenSSL` and reports version 3 or later. A colleague on Windows would use Git Bash or Windows Subsystem for Linux (WSL) instead.

```bash
openssl s_client -connect git.example.com:443 \
  -cipher ECDHE+AESGCM -groups P-256:P-384:P-521 \
  </dev/null 2>&1 | grep -E 'Cipher is|sigalg'
```

**First run.** The output contains `Cipher is (NONE)`. Before touching the server, Priya verifies that 443 is the right port and that no proxy or firewall is in the way. She then turns on the P-384 curve and ECDHE cipher suites with AES-GCM, keeping the current cipher suites turned on too. She also looks at the certificate's key, because a DSA key would mean switching to an ECDSA or RSA certificate. This key is not DSA.

**Second run.** A cipher name now appears, but so does a `sigalg` value starting with `dsa`. That result takes precedence, and an uppercase `DSA` would mean the same thing. Priya gets a new certificate from a certificate authority that signs with ECDSA or RSA.

**Third run.** The output shows `Cipher is` with a cipher name and no DSA `sigalg`, so the server needs nothing further.